**Where do I edit a Claude Tag Bundle that the API isn't allowed to change?**

Edit it in claude.ai. A Bundle is a named set of access for Claude in Slack, and the Claude Tag API (beta, available to Claude Enterprise organizations only) can change parts of one: instructions, GitHub repositories, plugins, credentials for outside services, and allowed and blocked domains. Some Bundles are exceptions, and their contents change only in claude.ai.

The Claude Tag Bundle rules and limits reference identifies which Bundles you can't change, so consult it before you put a Bundle under automation. Organization owners and Claude Tag admins also use claude.ai to create Bundles, and it's the only place where they can delete one.